**Retiring a name or option in the Rust SDK**

An old name does not vanish when a contributor to the Anthropic SDK for Rust renames or removes something: it survives as a deprecated alias, and the deprecation says what replaces it. Unreleased names are different, since they are renamed outright with no alias. For an option on its way out, the sequence is to keep it functional, mark it deprecated, then drop it at the next breaking release, with failure on use reserved for old behavior that cannot be honored at all. These steps come from the anthropic-sdk-rust CLAUDE.md.